**How to turn on live previews for a Managed Agents stream**

Live previews in Claude Managed Agents let a client show the agent's text while the model is still producing it, instead of waiting for the finished `agent.message` event. They are enabled on each stream connection separately.

1. **Pick the event types to preview.** The query parameter is `event_deltas[]`, and it is repeated once for each type. Only `agent.message` and `agent.thinking` are accepted. Any other value gets a 400 response, and so does a request that carries more than 100 values.

2. **Pick the stream.** The parameter works on both stream endpoints: the session-level stream at `GET /v1/sessions/{id}/events/stream`, and the stream of an individual session thread at `GET /v1/sessions/{sid}/threads/{tid}/stream`.

3. **Add the parameter.** In the Python SDK, which exposes sessions under the beta namespace, pass a list:

```python
stream = client.beta.sessions.events.stream(
    session_id=session.id,
    event_deltas=["agent.message"],
)
```

4. **Protect the brackets when working in a shell.** A bare `[]` is a glob pattern to the shell. Either put the whole URL in quotes or percent-encode the brackets as `%5B%5D`. An encoded request that previews both types looks like this:

```
GET /v1/sessions/{id}/events/stream?event_deltas%5B%5D=agent.message&event_deltas%5B%5D=agent.thinking
```

A second connection to the same session gets no previews unless it also sends `event_deltas[]`, because the opt-in belongs to the connection and not to the session.